**Where does my conversation go when I say yes to the survey?**

Two colleagues answer the same prompt. Hana uses Claude Code with her Anthropic login. Dmitri, a contractor, uses Claude Code through a third-party provider. After a survey question about how the session went, both agree to share their session transcript, and Dmitri wonders whether the same thing happened on both machines.

It didn't. When a user agrees to share a transcript from a Claude Code survey prompt, such as the session quality survey, Claude Code normally uploads it to Anthropic, which is what happened for Hana. In three cases it saves a local archive instead: on third-party providers, on Claude apps gateway sessions, and when no Anthropic credentials are available. Dmitri's setup falls under the first case, so his transcript was written to a local archive in place of the upload.